There are two ways to supply a file's data to a Claude skill with the Anthropic Terraform provider: write it as UTF-8 text in `content`, or point `source` at a file on disk to upload. Exactly one of the two must be set. The file's location inside the skill is always needed too, in the required `path`. These three arguments make up a `file` block of `anthropic_skill`.

```terraform
file {
  path   = "my-skill/template.xlsx"
  source = "${path.module}/files/template.xlsx"
}
```